Most approvals from Kenji's help-desk bot succeed, yet one connector that the finance team wants in Claude fails every time. He suspects that it needs extra information which his call does not supply.

The bot uses the Admin API's Approve Connector Request endpoint, `POST /v1/organizations/connector_requests/{directory_connector_id}/approve`. It returns HTTP 400 with error code `connector_requires_setup` when enabling the connector needs input that only claude.ai's settings can take, and `details.setup` says which input. While the organization has no Connector for that listing, the connector cannot be enabled through the API.

Kenji should route the case to an organization owner. When the owner enables the connector in claude.ai, that action approves the Connector Request, the object that gathers members' requests for that connector. The Connectors API is in beta (`anthropic-beta: ce-connectors-2026-09-16`), for Claude Enterprise organizations only, and unavailable with HIPAA readiness enabled.